**Which Console role manages keys, webhooks, vaults, and credentials?**

An engineer who has to manage API keys, webhook endpoints, vaults, and credentials in the Claude Console can be given the Limited Developer role, which covers all four. The same role also lets that engineer check usage and cost data, see MCP tunnels, and work in Claude Code and the playground. The Developer role includes these permissions too, along with some additional ones.